**If I leave out the pay or the required credentials, Claude is supposed to ask me instead of filling in something plausible. Correct?**

Correct. In Anthropic's Small Business plugin, the role intake of the job-post-builder skill (the opening step that collects details about the position) gives Claude a firm rule: "Never guess at a field to avoid asking." The stated reason is that a wrong assumption about compensation or credentials costs more than a question. The rule covers any intake field, and those two are the examples named in the reasoning. Missing items are meant to reach you together in one grouped message.